**When `.env` and `access.json` are read**

`.env` and `access.json`, the state files of the Telegram plugin in Anthropic's claude-plugins-official repository, are read on different schedules. The server reads `.env` once at boot, so a changed bot token needs a session restart or `/reload-plugins`, and the `/telegram:configure` skill tells Claude to say so after saving. `access.json` is re-read on every inbound message, so policy changes made through `/telegram:access` take effect immediately, with no restart.